**Q: I'm new to healthcare APIs and just installed Anthropic's Claude for Healthcare plugin. Does it cover how apps get permission to read FHIR data, and can I use it with our live hospital system?**

It covers authorization, but it isn't meant for live clinical work. The plugin, published in the GitHub repository `anthropics/healthcare`, includes a skill called `fhir-developer`, and that skill carries a reference file named `smart-auth.md`. The file describes SMART on FHIR as the standard authorization framework for FHIR APIs, built on OAuth 2.0, and walks through discovery, scopes, launch context, backend services and scope enforcement.

Anthropic labels the whole plugin experimental. It is provided as-is for evaluation against test/sandbox systems and is not validated for clinical use, so try it against a sandbox server.